"Does your product use AI or machine learning for any feature we've enabled?" is a question to put straight to vendors whose products may contain AI the company has not noticed. For consumer AI that staff picked up without central approval, IT holds useful signals: DLP alerts, browser extension usage and SaaS spend. Both suggestions belong to the shadow AI discovery step in the cold-start interview of Anthropic's ai-governance-legal plugin.